**Q: So I've had this long, really interesting chat with Claude about careers, and now it's kind of all over the place. How do I turn it into something usable?**

Make a career map, which is the closing stage of the exploration exercise in Claude Academy's "AI in career planning" lesson from AI Fluency for Students. It takes four steps. First, ask Claude to summarize potential paths based on your discussion. Second, identify 2-3 roles that genuinely interest you. Third, note the skill gaps between where you are now and where you want to be. Fourth, save the exploration so you can refer to it later. The summary comes from the AI, while picking the roles is your call.